A technical recruiter can describe his ideal candidate in one sentence, yet the search tools he uses make him tick fixed boxes that never quite capture it. Braintrust, an AI-powered recruiting platform that uses Claude, was working on this problem when Anthropic published its case study of the company. The feature is called Semantic Search. It allows recruiters to search for candidates using natural language queries, meaning requests written in ordinary sentences, instead of rigid filters. The case study lists Semantic Search as one of three features where Braintrust integrated Claude, next to the AI Recruiter and the Job Description Generator. It was described as in development at that time, so the recruiter should not take the case study as evidence that it had been released.